**Authenticating raw cURL calls in Linked billing**

Calling the Claude API from cURL while working through Linked billing, the beta that bills a customer's Claude organization, requires an access token for the developer's operator service account. The cURL samples pick that token up from an environment variable, which should exist only where cURL runs, since it outranks federation for SDK and CLI code. The variable is `ANTHROPIC_AUTH_TOKEN`.